**I work at a university foundation office, and a friend runs a K–12 school. Can either of us get Claude's nonprofit pricing?**

Your friend's school is in an eligible category. Claude for nonprofits is open to 501(c)(3) organizations and their international equivalents, K–12 schools, and qualifying healthcare organizations.

Higher education institutions are not eligible, so the university itself can't get the pricing. The other excluded groups are government agencies, political campaigns and healthcare systems. Healthcare appears on both lists in different forms: a qualifying healthcare organization is eligible, while a healthcare system is not. Nonprofit status is verified through Anthropic's partner Goodstack.